**The new provider is written down. What makes it take effect?**

With the provider's `inference:` sample in the settings file and its credential given to the server, two steps remain on self-hosted Claude Managed Agents: restart your servers, then check the provider. A restart isn't enough on Docker Compose when the credential step edited `.env` or `docker-compose.yml`, since restarting leaves those files unread. In that case, skip the restart and run `docker compose up -d`, and check the provider afterward.